**Correct way to handle a refusal in a streamed Claude response?**

Short version please: a safety classifier stops the stream, and then my code does what?

**Answer:** Three steps cover it for the Claude Messages API:

1. Check the stop reason when the stream ends. A refused stream has `stop_reason` `"refusal"`, and that value isn't available earlier.
2. On a refusal, replace the partial text with a message to the user, since the API can't retract what you displayed.
3. Remove the declined turn from the conversation history.

The third step is easy to miss. While the declined turn stays in the history, later requests to the same model keep being refused, so clearing the screen alone leaves the conversation stuck.